A small recipe-publishing team hosts its editing agent with self-hosted Claude Managed Agents on Docker Compose. For a rollback, the developer added a line to `.env` to stop old session files from being deleted. The stack now runs a release later than 0.17.x with no recent restore, and the developer wants the earlier behavior again.

The line is `CMA_SANDBOX_WORKSPACE_KEEP=0`, which disables idle cleanup, the deletion of `/workspace` files after a set idle time. After copying files worth keeping, edit the running release's `.env`:

- If the setting had a value before the rollback, set it to the value you wrote down.
- If you added the line, delete it. The default limit is 7 days.

This developer deletes the line. Once no session is running, they apply the change in that release's Compose directory:

```bash
docker compose up --build -d
```